**Q: I pay for Claude Max and I've decided to leave. I figured I'd just delete the account today and that would take care of the subscription too. Right?**

No, the order is the other way around, and there is a wait in the middle. A Claude account with a paid Pro or Max subscription can't be deleted right away. First, cancel the subscription from your Billing settings. Next, wait until your current subscription period ends. Only after the subscription has lapsed do you go ahead with deletion, which you start from Settings, then Account, by clicking "Delete Account" and following the prompts. Because deletion is permanent and you lose access to saved chats, export any data that you want to keep before that final step.